**Multi-agent work in Claude Code: releases 2.1.33 and 2.1.47**

Claude Code, Anthropic's agentic coding tool for the terminal, supports workflows in which several agents take part. Two releases, 2.1.33 and 2.1.47, added controls for defining those agents, observing them and stopping them.

Release 2.1.33 worked on the definition side. An agent's frontmatter, the block of fields in its definition, gained a `memory` field that enables persistent memory for the agent. The field accepts one of three scopes: `user`, `project` or `local`. The same release let an agent's "tools" frontmatter restrict which sub-agents can be spawned, using `Task(agent_type)` syntax. It also introduced two hook events for multi-agent workflows, `TeammateIdle` and `TaskCompleted`.

Release 2.1.47 extended what hooks receive. The inputs to the Stop and SubagentStop hooks gained a field named `last_assistant_message`, which carries the text of the final assistant response. A hook that needs that text can read it from its input and does not have to parse transcript files.

Keyboard control over agents changed in 2.1.47 as well. Killing all background agents had been done by double-pressing ESC; from this release the key is `ctrl+f`. Pressing ESC to cancel the main thread leaves background agents running, which gives the user more control over the agent lifecycle. Moving between teammates was simplified too. Where both Shift+Up and Shift+Down had been used, 2.1.47 kept only Shift+Down and made it wrap.